**What a Managed Agents vault does not restrict**

A Claude Managed Agents vault keeps an MCP token out of the sandbox, but it places no limit on what the agent can do. The agent can still do anything that the OAuth grant and the enabled tools allow. Anthropic's Sentry triage quickstart keeps both read-only. The grant is what the user approves on Sentry's consent screen, which is **Inspect Issues & Events** and **Seer** only. The `mcp_toolset` is fail-closed with four tools enabled, so tools that Sentry adds later do not appear.